**Questions and Answers: The "Introduction to Claude Cowork" Course**

*What does the course teach?*
This Claude Academy course teaches how to delegate multi-step work to Claude in Claude Cowork, including research, documents, and browser tasks. It takes a learner from first launch to confident daily use.

*Who should take it?*
The course is aimed at knowledge workers whose days go to moving information between files, apps, and tools, and who want Claude to take on real work with several steps.

*Which plan is required?*
A paid Claude plan is required: Pro, Max, Team, or Enterprise.

*Is any software needed?*
The lessons that work on folders on the learner's computer need the Claude desktop app.

*Does a learner have to know how to code?*
No. Neither coding nor command-line experience is expected. Being comfortable with everyday desktop apps is enough.

*How long is it?*
The course runs 2.5 hours and includes 1 quiz.

*How is it organized?*
There are four parts:

- **Meet Claude Cowork** has 4 lessons on what Cowork is, how to set it up, and a first end-to-end task.
- **Make Claude Cowork yours** has 4 lessons on standing context, skills, and plugins.
- **Use Claude wherever you work** has 2 lessons on Claude in Chrome and the Claude add-ins for Office apps.
- **Sharing and safety in Claude Cowork** has 4 lessons on reviewing work, validating skills, and sharing with a team.